Headless Toolkit exposes the full capabilities of the Salesforce platform so that humans and agents can build, act, and deliver experiences on any surface. Claudeforce, the August 2026 deepening of the partnership between Salesforce and Anthropic, positions Claude as the preferred model for third-party AI experiences built on Headless Toolkit.